**Deleting an app's own limit doesn't always make it unlimited**

A customer who clears an app's individual monthly amount may find the app still restricted. That happens when an Admin or Billing member has saved a fallback through **Set default** or **Edit** under **Default spend cap**, because the fallback takes over. With no fallback saved, the app ends up uncapped. The action that triggers this in Linked billing (Claude Platform, beta) is **Remove cap**, found by clicking the app on the Linked platforms page and opening **Edit spend cap**.